**Q: Reading about refusals in the abstract isn't clicking for me. Are there concrete demos on Claude Platform where I can see what happens?**

There are. The refusals and fallback examples on Claude Platform show refusal handling and fallback in use, with a sample and its result. Fallback here means that another model handles a refused request. Four situations are covered:

- Retrying on another model, where your code detects the refusal and the conversation stays with the second model.
- Streaming with server-side fallback, including marking where another model takes over.
- Recovering from a rejected fallback credit retry through simpler retries, without running server tools twice.
- Retrying refused batch requests in a second batch sent to another model.